**Q: How do I get a list of all the Plugins my organization has through the Claude API? And does that include the ones individual people made for themselves?**

Call the List Plugins endpoint of the Claude API:

```
GET /v1/organizations/plugins
```

It returns the Plugins created under the organization, with the newest first. The list draws on both kinds of plugin marketplace, which is the place where Plugins live. You get the Plugins in the organization's own plugin marketplaces, and you also get those in members' personal plugin marketplaces. So the answer to your second question is yes: a Plugin that a member keeps in a personal marketplace appears in this listing alongside the organization's own.